Product photos in Lucía's in-chat furniture catalog load only some of the time. She had also hoped to read a saved preference from the chat page's own cookies.

Both run into limits that the `build-mcp-app` skill in anthropics/claude-plugins-official lists for MCP app widgets, the interactive components a host renders in a sandboxed iframe. A widget cannot access the host page's DOM, cookies or storage, so the chat page's cookies are out of reach. A widget also cannot load remote images reliably. The skill's fix is to inline images as `data:` URLs on the server side. Lucía changes her MCP server so that it converts each photo to a `data:` URL, and the widget displays that value in place of a remote image address.